Structured outputs and prompting are two Claude Platform routes to consistent responses, and flexibility decides between them. The structured outputs feature is for JSON that follows a schema, and Anthropic directs that case to it. Prompting techniques, such as defining a format in the prompt or providing examples of the output, remain the choice when the developer needs more flexibility than a schema allows.